**`parametric_check.ran`**

`parametric_check.ran` records that the parametric check of a CAD model took place in the design-space-explore skill of Anthropic's Claude for Manufacturing plugin. It is always `true` once the step executes, even when every parameter checks out clean. The skill's reasoning is that a model that passed and a model that was never checked look identical unless the check itself is on the record. This follows the plugin's shared file `absent-is-not-zero.md`, under which an absent verification is not the same fact as a confirmed one.